A new hire on an electronics store's team is asked to list every action the shopping assistant can take, what its on-screen components expect, and what comes back from a lookup. The assistant is the shopping agent in Anthropic's repository anthropics/commerce-agents, and three modules of the `shopping_agent` package answer the three parts.

`tools/registry.py` holds the tool contracts, and it keeps them in a fixed order. `tools/presentation.py` holds the payload schemas for the built-in presentation tools. `serialization.py` holds the payloads that read tools return.

All three are under `shopping-agent/core`, which contains what the Messages API, Claude Agent SDK and Managed Agents paths agree on. The new hire can therefore compile the list once without repeating it for each path.